`BrowserHoldKeyToolUseBlock`, `BrowserHoverToolUseBlock`, `BrowserJavaScriptExecToolUseBlock` and `BrowserKeyToolUseBlock` are tool use blocks in the Claude Messages API that share one shape. Each has `type: "tool_use"`, an `id` string matching `^[a-zA-Z0-9_-]+$`, a `caller`, an `input` object, a `name` and `toolset_name: "browser"`. The `name` is `"hold_key"`, `"hover"`, `"javascript_exec"` or `"key"` respectively. The hover block shows the layout:

```
BrowserHoverToolUseBlock object
  type: "tool_use"
  id: string
  caller: ToolUseCaller
  input: BrowserHoverInput
  name: "hover"
  toolset_name: "browser"
```